During a sprint review, a developer wants to show a product manager how a grant-application research agent works. The agent runs on Claude Managed Agents, and the developer normally follows it from a shell with the `ant` CLI. The product manager would rather not read terminal text on the shared screen.

The `--web` flag changes where the session appears. It arrived on September 10, 2026, in `ant` CLI version 1.32.0, along with the command that it belongs to:

```
ant beta:sessions connect --web
```

Without the flag, `ant beta:sessions connect` attaches the terminal itself to the Managed Agents session. With it, the CLI serves the Claude Console's session viewer locally and opens the session in that viewer in place of the terminal. The developer runs the same command as usual, adds the flag, and presents the viewer.